Whenever Dana, a support engineer, pastes a long customer log into Claude's chat box in VS Code, she types "log starts here" and "log ends here" around it. Text copied from tickets sometimes carries hidden characters too.

Claude Code 2.1.280 (September 22, 2026) improved the VS Code extension's chat box on both counts. A paste over 800 characters or over 2 line breaks became marked, so Claude can tell it from what she typed. Crossing either threshold is enough, so her long logs qualify without hand-written markers.

The release also began removing invisible Unicode formatting and tag characters. For pasted text they are removed with a notice, which explains the message Dana may see after pasting. For anything else in the prompt they are removed before it is sent.